**Faster searches without a separate tool round-trip**

To speed up searching and remove a separate tool round-trip, Anthropic changed how native Claude Code builds for macOS and Linux search, starting in version 2.1.117. Windows users and those who installed from npm saw no change in that release. On the affected builds, the dedicated `Glob` and `Grep` tools gave way to embedded `bfs` and `ugrep`, reached via the Bash tool.